The prefix check is the part of Claude API preserved thinking that compares the `system` prompt, `tools` and messages preceding a replayed `thinking` block against the record in that block's `signature`. Two identifiers go with it: `prefix_mismatch_behavior` and `input_transformations`. Its result is documented separately for each model. Claude Fable 5.2, Claude Mythos 5.2, Claude Fable 5.1, Claude Mythos 5.1, Opus 5.5+, Sonnet 5.5+ and Claude Haiku 5.5 have preserved thinking, and a developer looks up the entry for the model in use.